**Normal, Thinking, and Verbose**

**Normal**, **Thinking**, and **Verbose** are the three transcript view modes in Claude Desktop's Code tab, and they set how much detail the chat shows. **Normal** collapses tool calls into summaries and gives full text responses. **Thinking** also collapses tool calls into summaries and adds Claude's thinking. **Verbose** shows every tool call, file read, and intermediate step Claude takes, plus Claude's thinking. **Thinking** appears in the menu only after Claude has produced thinking in the session you're viewing.